Hostinger Horizons, Hostinger's AI website and app builder, connects Claude to an e-commerce engine that Hostinger built internally. The engine handles backend functionality such as inventory, order management and secure payments. Anthropic's case study treats this as the most critical part of the integration and says it made Hostinger Horizons the first ever AI-powered coding tool with integrated online store functionality.